A source type of `"direct"` is what an RBAC Group in the Claude Enterprise tenant receives when it is created via the Claude API. RBAC stands for role-based access control. The request that adds such a group is `POST /v1/organizations/rbac_groups`, which the beta reference names Create RBAC Group.